### From a Python string to a delivered tool result

Your custom tool returned the string `All 42 tests passed.`, and it needs two layers of wrapping before a Claude Managed Agents session receives it. First the string goes into a text block within a list, which serves as the `content` of a `user.custom_tool_result` event. Then that event goes into the `events` list given to `client.beta.sessions.events.send`. Below, `event` is the `agent.custom_tool_use` event being answered.

```python
blocks = [{"type": "text", "text": "All 42 tests passed."}]
result = {
    "type": "user.custom_tool_result",
    "custom_tool_use_id": event.id,
    "content": blocks,
}
client.beta.sessions.events.send(session.id, events=[result])
```